**How to Deploy a Configuration with Turf from Claude Code**

The Turf plugin lets you plan, apply and destroy Terraform-compatible configurations from Claude Code. These steps take you from an unprepared machine to a deployment.

1. **Check your machine.** Turf needs Node 18+ and either macOS or Linux. Its marketplace listing states that nothing else is required.

2. **Add the plugin.** The listing offers an "Add to Claude" link. The Turf component that comes with the plugin runs on your computer.

3. **Let the first start finish.** The first start downloads Turf. The engine, for its part, starts on demand.

4. **Decide whether the default approval rule suits you.** By default, a low-risk plan is applied by Claude itself, while any other plan or a destroy leads Claude to ask you first. If you want different behavior, your AGENTS.md or CLAUDE.md file can change that rule.

5. **Run the deployment command.** Type:

```
/turf:up
```

This deploys or updates the infrastructure in a configuration directory with Turf. The command runs only when you type it.

6. **Respond if asked.** Under the default rule, a plan that is not low-risk waits for your answer, because Claude asks before applying it.

For a later update to that directory's infrastructure, type `/turf:up` again, since the same command handles both deploying and updating.